A career coach likes to put a tidy office image behind her during calls on her coaching portal. On her laptop the option works, but a client on an iPhone can't find it, and another sees it grayed out. She asks her developer why.

The portal uses the Zoom Meeting SDK for Web, and the feature is the virtual background. The troubleshooting guide in the Zoom plugin for Claude lists three causes for a missing or grayed-out option: the SharedArrayBuffer browser feature is unavailable, the browser is unsupported (Safari, iOS, Android), or the hardware has limitations. It advises checking support first:

```javascript
ZoomMtg.isSupportVirtualBackground({
  success: (data) => {
    if (data.result.isSupport) {
      // VB supported
    } else {
      console.log('VB not supported:', data.result.reason);
    }
  }
});
```

`data.result.isSupport` says whether the feature is supported, and `data.result.reason` gives the reason when it is not.